**Our release script updates a lot of plugins in one go for our Claude Enterprise organization. I assumed each endpoint or each plugin gets its own rate limit. Is that how it works?**

It isn't. Create Plugin Version (`POST /v1/organizations/plugins/{plugin_id}/versions`) allows 60 requests per minute, counted per organization. That allowance is also shared: every Claude Plugins API request that creates, changes or deletes something draws from the same 60.

If another job in your organization makes 20 such write requests in a given minute, your script has 40 version uploads left in that minute. Pace the release script against the organization's total Plugins API write traffic, not against its own calls alone.